Helen manages the software budget at a small accounting practice. Their contract developer says he wants to keep the Claude Code feature that brings in a second model's input after it switches off in January. Helen has two questions: whether that is possible, and whether it costs anything.

It is possible for the time being. Anthropic's December 21, 2026 changelog entry says the experimental advisor turns off starting January 5, 2027 when Claude Code is used through Anthropic's own API and apps, except Claude Enterprise in AWS Marketplace. It adds that users can, "for now", turn the advisor back on with an environment variable.

On cost, Anthropic says that when the advisor is on, advisor calls count toward the plan's usage limits or are billed. Which one happens depends on the plan and on the advisor model, so Helen needs both details from the developer before she approves it.